During pair programming on a tenant maintenance-request bot, two developers want session messages to land in the terminal's scrollback so that they can compare runs. Each time they list events, a navigable view opens in place of printed lines.

That view is the interactive explorer, which list commands in the `ant` CLI open by default when run in a terminal. Passing `--format auto` overrides it, and the results are printed. For reading a Claude Managed Agents session's messages with `ant beta:sessions:events list`, the flag goes alongside the others:

```bash
ant beta:sessions:events list \
  --session-id session_01JZCh78XvmxJjiXVy3oSi7K \
  --type agent.message \
  --transform 'content.0.text' \
  --raw-output \
  --format auto
```

Here `--type` selects the agent's messages, `--transform` picks the text of each message's first block, and `--raw-output` prints that text without quotes.